**Q: I've deconvolved my slide with DestVI and I'm curious which cell types tend to turn up near each other. What analysis covers that?**

Use squidpy's co-occurrence analysis on each spot's dominant cell type. For spatial cell type interactions, the scvi-tools skill of the Bio-Research plugin (anthropics/knowledge-work-plugins) does this in its spatial transcriptomics reference. It first builds a neighbor graph with `sq.gr.spatial_neighbors`. It then labels each spot in `obs['dominant_type']` with the cell type that has the highest DestVI proportion, and computes and plots co-occurrence with that column as `cluster_key`:

```python
sq.gr.spatial_neighbors(adata_spatial)

prop_cols = [f'prop_{ct}' for ct in cell_types]
adata_spatial.obs['dominant_type'] = adata_spatial.obs[prop_cols].idxmax(axis=1)
adata_spatial.obs['dominant_type'] = adata_spatial.obs['dominant_type'].str.replace('prop_', '')

sq.gr.co_occurrence(adata_spatial, cluster_key='dominant_type')
sq.pl.co_occurrence(adata_spatial, cluster_key='dominant_type')
```